**Q: I haven't touched the code, yet `agent.py` in the Agent SDK workshop throws a SyntaxError. Python 3.9 should be fine for this, shouldn't it?**

Python 3.9 is too old. The Python Claude Agent SDK uses `X | Y` union syntax, which needs Python 3.10 or newer. A "SyntaxError" when running `agent.py` in Anthropic's anthropics/agent-sdk-workshop repository therefore probably means that you are on 3.9 or older. Check which version you are really running:

```bash
python --version
```

When several Python versions are installed, plain `python` may point to an old one. In that case, call a newer interpreter explicitly by name, such as `python3.10` or `python3.11`.